`MessageCreateParams::builder()` assembles a Messages API request to Claude in the Anthropic Rust SDK. Its `model` method accepts a value such as `Model::ClaudeOpus5_6`, `max_tokens` accepts a number such as 1000, and `messages` accepts an array of message values made with `MessageParam::user`. Calling `build()` finishes the parameters, which `client.messages().create(params).await?` then sends.

```rust
let client = Client::from_env()?;
let params = MessageCreateParams::builder()
    .model(Model::ClaudeOpus5_6)
    .max_tokens(1000)
    .messages([MessageParam::user("What is tidal power?")])
    .build();
let message = client.messages().create(params).await?;
```